**An older runtime and a new library**

A regional bus company runs its scheduling system on Java 8, and Tomasz, the operations administrator, has no upgrade window this year. A colleague proposes having Claude summarize drivers' shift notes inside that system. Tomasz assumes any AI library will demand a newer runtime and prepares to reject the idea.

He does not need to reject it on those grounds. The Anthropic SDK for Java, the library that gives Java applications access to the Claude API, requires Java 8 or later. Java 8 is the minimum, so the scheduling system already meets the runtime requirement, and newer Java versions meet it too. A system still on Java 7 or earlier falls below the requirement.

With the runtime question settled, the team can add the dependency, for example in Gradle:

```kotlin
implementation("com.anthropic:anthropic-java:3.27.0")
```